Checking a Python application built on the Claude Agent SDK is the job of an agent named `agent-sdk-verifier-py`, while a TypeScript application goes to its counterpart, `agent-sdk-verifier-ts`. Starting a fresh project in either language is done with the command `/new-sdk-app`. These two verifier agents and that one command together are what the Agent SDK Development Plugin, in Anthropic's `claude-plugins-official` repository, provides.